When an organization no longer wants the Claude sidebar in its Google Docs, Sheets, and Slides, an admin can withdraw it for everyone, with users losing it at their next file reload. The path runs through the Google Admin console: Apps, Google Workspace Marketplace apps, Apps list. Choosing "Claude" there and clicking "Uninstall app" removes the beta extension Claude for Google Workspace.